If the final entry in a Claude API conversation is a prefilled assistant message, Claude Mythos Preview and every Claude 4.6 or later model turn the request down. The caller receives HTTP 400 with a body marked `"type": "error"`. Inside it, `error.type` equals `invalid_request_error` and `error.message` reads "This model does not support assistant message prefill. The conversation must end with a user message." That response is the unsupported-prefill error, one of the API's common validation errors, and it means the chosen model does not accept assistant message prefill.